Financial reports scoped to a user's company can be run and edited by Claude on request, and Claude can likewise be asked to search the chart of accounts and tax codes. These accounting requests go through the Light connector, the Claude marketplace entry for the Light finance platform, after the user has connected it. Its tool list includes `search_accounts`.